The legend in a Claude Science animation or interactive visualization in Claude works as a control as well as a key. Selecting a name in the legend hides or shows that part of the result, which lets the user focus on one part. This applies to animations and to interactive charts, networks, 3D views, and maps opened in the interactive viewer on a computer, after Claude Science has been added.